During a pair-programming call, two developers test an agent that plans observing nights for an amateur astronomy society. One is sharing a terminal window and would like both of them to watch the run there. Later they want the fuller visual view to study a puzzling telescope choice.

One command in the `ant` CLI covers both needs for Claude Managed Agents, a beta feature:

```bash
ant beta:sessions connect
```

It can follow the session in your terminal, which suits the shared window. It can also open the same session viewer that the Claude Console provides. That viewer has a timeline minimap of activity over time, a transcript grouped by model request, and an Inspector side panel with Session, Events, Tools, Resources, and Threads tabs. The session viewer is only accessible to Developers and Admins.